An HTTP status alone does not always tell why a change to a Plugin's served version failed in the Claude Enterprise Plugins API, because several causes share a status. A 409 can be `scan_pending` or `skill_name_taken`, a 400 can be `scan_failed`, `cmek_key_disabled` or `cmek_key_network_blocked`, and a 403 can be `sandbox_egress_restricted`. General HTTP errors remain possible as well. To tell the six specific codes apart, a caller of the Update Plugin endpoint reads `error.details.error_code` in the response body.